`apiKey` is a named argument of the `Anthropic\Client` constructor in the Anthropic PHP SDK. It supplies an API key explicitly, and it should be used only when a specific key must be injected. In other cases, such as local development with Claude Managed Agents, `new Client()` with no arguments resolves credentials from the environment.

```php
use Anthropic\Client;

$client = new Client(apiKey: 'your-api-key');
```